A staged rollout is the way to deploy Claude Desktop's migration from a cloud provider to Claude Enterprise. The configuration change goes to a few computers on each operating system first and reaches the rest of the fleet afterward. One extra check applies if the policy or profile sets `allowedWorkspaceFolders`, a list that limits which folders the migration brings. In that case, the administrator opens a migrated project and a session in it on those first computers and confirms that their files are there before continuing.